Tracing a flagged message back to its sender in Enterprise Frontier Safeguards (beta) can happen at three levels. The user comes from `user_id` in the `metadata` you sent, found within `request`. The organization comes from `organization_uuid`. The workspace comes from `workspace_uuid`, a UUID that is not the `wrkspc_` ID, or `null` when none is named. All three sit alongside the message `id`, `request_time`, `source`, and `schema_version` in the Safety Case Transcript, a readable copy of that message.